`amount` is the body parameter of the Claude API's beta Approve Spend Limit Increase Request endpoint that sets the requester's new per-user spend limit. Its type is string, and it holds a non-negative integer in decimal form. The unit is the minor unit of the currency, which is cents for USD. A value of "50000" therefore means $500.00, not $50,000.

```json
{
  "amount": "50000",
  "period": "monthly"
}
```